# Memories as Terraform resources: `anthropic_beta_bedrock_memory`

The Anthropic Terraform provider, which is in public beta, manages an Anthropic organization and its Claude Managed Agents resources as code. One of its resources, `anthropic_beta_bedrock_memory`, represents a memory: a text document that sits at a path inside a memory store.

Three string arguments are required. `memory_store_id` names the store, `path` gives the document's location in it, and `content` holds the text. Two further arguments, `betas` and `precondition`, are optional. The provider's documented example sets only the required three and supplies the store by referring to another resource in the configuration:

```terraform
resource "anthropic_beta_bedrock_memory" "example_beta_bedrock_memory" {
  memory_store_id = anthropic_beta_bedrock_memory_store.example_beta_bedrock_memory_store.id
  content         = "Prefers short answers, with dates in ISO 8601 format."
  path            = "/preferences/formatting.md"
}
```

Although the path looks like the natural handle for a memory, it is not the one that operations use. Each memory has a unique ID of the form `mem_...`, exposed as the read-only `id` attribute, and that ID is what you pass to retrieve, update or delete the memory. It stays the same when the memory's path changes.

A second identifier, the read-only `memory_version_id`, has the form `memver_...` and points to the memory version that holds the memory's current content. Memory versions carry no flag that marks the latest one, so the way to recognize the current version is to compare version IDs with this field.